An engineer on an online bookshop's team is writing his own small program that fetches pending agent jobs over raw HTTP and runs catalog cleanup commands on an in-house server. While listing what each request needs, he wants to know whether he has to opt in to anything first.

He does. His program is a custom worker for Claude Managed Agents self-hosted sandboxes: a process that claims queued sessions and runs their tool calls. Calling the Environments Work endpoints directly is the supported way to build one. Self-hosted workers are part of Managed Agents, which is in beta on the Claude API and Claude Platform on AWS, and one beta header is required: `managed-agents-2026-04-01`. A beta header gives access to features before they join the standard API. The requirement holds whichever supported model the agent uses, so his requests should carry that exact value.